# Three sets of names in the Claude API's External Storage beta

External Storage is a bucket in an organization's own cloud account, registered through the Claude API's beta organization endpoints. When something goes wrong, three fields report it with fixed names, and each answers a different question.

| Field | Where it appears | What it identifies |
|---|---|---|
| `error_code` | Error details objects | Which error occurred |
| `check` | `BetaExternalStorageFailedCheck` | Which verification check failed |
| `role` | `BetaExternalStorageFailedCheck` | Which part of the access grant the check concerns |

**`error_code`.** The codes include `external_storage_in_use`, `external_storage_in_workspace_policy`, `external_storage_not_available`, `grant_required`, `invalid_storage_arn`, `provider_not_allowed`, `storage_already_registered`, `storage_attach_limit_reached` and `storage_capacity_reached`. The object for the last of these, `BetaStorageCapacityReachedErrorDetails`, adds a `field` string naming the request field at fault.

**`check`.** Thirty-six values are listed. Examples are `versioning`, `replication`, `region`, `public_access_block`, `ownership_enforced`, `object_lock`, `lifecycle_rules`, `kms_key_refused`, `default_encryption`, `bucket_policy`, `bucket_empty`, `assume_role` and `already_registered`, plus trust checks such as `trust_verify_role`, `trust_read_role` and `trust_ingest_role`. The value exists for code to branch on and has no data of its own. A check that the API does not name is reported as `other`.

**`role`.** Seven names are listed: `ingest`, `maintenance`, `media_erasure`, `read`, `transcripts`, `transcripts_verify` and `verify`. The field can also be `null`.

Neither the `check` list nor the `role` list is closed. New names may be added to both, so code that branches on them can meet a value outside the ones listed here.